A solo marketer at a software startup is publishing one announcement as a blog post, a landing page, an email, a social post and a case study. He needs closing prompts that suit each place instead of one line pasted five times.

The `content-creation` skill in Anthropic's marketing plugin (knowledge-work-plugins GitHub repository) gives sample calls to action, the prompts that ask a reader to act, sorted by context:

- Blog post: "Read our complete guide to [topic]" or "Subscribe for weekly insights".
- Landing page: "Start free trial", "Get a demo" or "See pricing".
- Email: "Read the full story", "Claim your spot" or "Reply and tell us".
- Social media: "Drop a comment if you agree", "Save this for later" or "Link in bio".
- Case study: "See how [product] can work for your team" or "Talk to our team".

He can pick one sample for each format and fill any bracketed slot.